An experiment with Claude Managed Agents is over, and the agent and environment that Terraform created should go away. Running `terraform destroy` immediately fails, because the beta Anthropic Terraform provider protects resources from deletion by default. Editing the file is not enough either: the protection has to be switched off through `terraform apply` before the destroy can succeed. Afterward the `anthropic_beta_environment` no longer exists, while the `anthropic_beta_agent` ends up archived. The line to add to both blocks ahead of that apply is this one:

```hcl
deletion_protection = false
```